Preparing for a committee meeting, a managing director wants to glance at a block of 25 share prices and see immediately which is the central estimate and which direction is better. The dcf-model skill, in the model-builder agent plugin of Anthropic's financial-services GitHub repository, sets formatting rules for the sensitivity tables in its discounted cash flow (DCF) model. These are 5x5 grids showing the implied share price under different pairs of assumptions.

Claude is instructed to apply conditional formatting to the cells, with a green scale for higher values and a red scale for lower values. The base case cell is bolded. Because the three tables are stacked vertically at the bottom of the DCF sheet, the skill also calls for 1-2 blank rows between them.